# Worked example: one request through the three loading stages of Agent Skills

Suppose an AI agent that supports Agent Skills has three skills available: one for legal review, one for a data analysis pipeline and one for presentation formatting. Each skill is a folder with a `SKILL.md` file of metadata and instructions. A user asks the agent to format a slide presentation. The agent handles its skills through progressive disclosure, which means that it loads skill content in three stages named discovery, activation and execution.

**Discovery, at startup.** Before the request arrives, the agent has loaded the name and description of all three skills and nothing more. That is just enough for it to recognize when one of them might be relevant.

**Activation, when the task matches.** The request to format slides matches the description of the presentation formatting skill. The agent now reads that skill's full `SKILL.md` instructions into context. The legal review and data analysis skills do not match this task, so their instructions remain unloaded.

**Execution.** With the instructions in context, the agent follows them. If the skill bundles code, the agent can execute it, and if the skill references other files, the agent can load them as needed. Neither step is mandatory.

Tallying the context used for this request gives three names, three descriptions, one full set of instructions and whichever referenced files the agent loaded. Since full instructions load only when a task calls for them, adding more skills adds only a name and description apiece at startup. This is how an agent keeps many skills on hand with a small context footprint.